`/regulatory-legal:cold-start-interview` is the setup command of the regulatory-legal plugin in Anthropic's Claude for Legal repository (anthropics/claude-for-legal). It runs the cold-start-interview skill, which covers three things: the watchlist, the policy index and materiality. Each practice-area plugin in the repository is built around an interview of this kind, which learns the user's playbook. The same plugin also has `/regulatory-legal:matter-workspace`, a command that manages matter workspaces at the practice level.